Midway through configuring a clinic tool, a supervising attorney needs several minutes to find his filing guides. He worries the interview will roll on without him.

The `cold-start-interview` skill, the setup interview in Anthropic's legal-clinic plugin from the claude-for-legal GitHub repository, tells Claude to pause for real answers. It separates two kinds of question. The role and integration checks in Part 0 are tap-through. The ethical preconditions and Parts 1–5 need the supervising attorney to type answers or upload files, and this holds especially for Part 4, the seed documents that the clinic supplies.

When a question takes more than a quick tap, Claude is to ask it and say so outright: "This one needs a typed answer — I'll wait." It is not to move to the next question until the attorney responds, so he has time to locate the guides.